The `devexpress-blazor-charts` skill belongs to DevExpress Blazor Components, a Claude marketplace plugin. It generates and configures DevExpress Blazor Charts, namely the components `DxChart`, `DxPieChart` and `DxPolarChart`. Common chart types are within its scope: line, bar, area, pie, donut, scatter, bubble and financial. It also covers data binding, axes, series and labels.